**Q: I thought `match` and `transform` only ran for push and webhook. Will clients that poll my emit-only MCP event get raw, unfiltered events?**

They won't. Under the non-normative SDK guidance in SEP-3415, the MCP Events Extension (created 2026-10-05), the SDK applies the same hooks to polling.

An emit-only event type has no check function, so an `events/poll` request reads from a ring buffer that holds recently emitted events. During that read, the SDK runs your `match(ctx, event, arguments)` hook to decide whether the subscriber receives each event, and your `transform(ctx, event, arguments)` hook to shape the payload. A poll subscriber that filters incidents by `severity` therefore sees the same filtering and shaping as a push or webhook subscriber with the same arguments.